**`zchar_t*` caption text in the Windows Zoom Meeting SDK**

`zchar_t*` is the type in which caption text arrives, and it is a wide string. The captions guide in the Zoom plugin (anthropics/knowledge-work-plugins) lists Unicode handling as a common pitfall and says to convert this text to UTF-8 for display. The type appears in the `IClosedCaptionControllerEvent` callback that is called when a manual closed caption is received.

```cpp
virtual void onClosedCaptionMsgReceived(
    const zchar_t* ccMsg,
    unsigned int sender_id,
    time_t time
) override;
```